**The `--plugin-dir` flag in Claude Code**

`--plugin-dir` tells Claude Code to load a plugin from a local directory, and the effect lasts for one session. In an organization that deploys managed settings, the flag has a limit: a managed entry overrides a `--plugin-dir` copy of the same name that comes from another source. This is relevant when the local copy's name matches a plugin listed in the managed `enabledPlugins` key.